# Choosing arguments for `anthropic_beta_claude_tag_bundle_targets`

The `anthropic_beta_claude_tag_bundle_targets` data source in the Anthropic Terraform provider (public beta) lists the Slack channels and workspaces a Bundle is attached to. It accepts three arguments, and this guide covers when each is needed.

**Is `bundle_id` ever optional?** No. It is the only required argument, a String holding the Bundle's `capp_` identifier.

**Does the Claude Tag beta value have to be listed in `betas`?** No. The data source always sends `experimental-claude-tag-2026-10-21` in the `anthropic-beta` header, whether or not `betas` is set.

**When is `betas` useful?** Set it when the request needs further values in the `anthropic-beta` header. It is an optional List of String, and its entries are added to the header rather than replacing anything. The header therefore combines three things: the always-sent `experimental-claude-tag-2026-10-21`, the provider's own `betas`, and the data source's `betas`.

**Should `max_items` be set?** That depends on whether the complete list is wanted:

- For every Bundle Target, omit `max_items`. All items are fetched when it is unset.
- A value of 0 has the same effect: it means all items, not zero items.
- For a bounded result, give a positive Number, which becomes the maximum number of items fetched.

A configuration that needs the whole list and no extra header values can be as small as this, with `"capp_..."` replaced by a real identifier:

```hcl
data "anthropic_beta_claude_tag_bundle_targets" "all" {
  bundle_id = "capp_..."
}
```